Dreams is a Claude Platform feature in research preview. On October 1, 2026, it gained support for three more models: Claude Opus 5.5, Claude Fable 5.1, and Claude Sonnet 5.5. A developer working with Dreams can use any of the three from that date, and the feature still carried the research preview label when this support was announced.